`hz-metavrx-ui-set` is an agent skill in the Meta VR plugin, available through the Claude marketplace. It builds app UI for Meta VR and Horizon OS with the MetaVrx UI Set, which is a Jetpack Compose component library and design system. The skill's topics include `UiSetTheme`, buttons, cards, controls, dialogs, dropdowns and inputs.